Whoever runs a file operation is the one positioned to check it. When Claude asks to view, create, edit, delete or rename a memory file, the code that carries out the request belongs to the developer's application. A malicious path such as `/memories/../../secrets.env` must therefore be caught by that code. For this reason, security safeguards for the Claude API memory tool are the developer's responsibility.